Preserved thinking ties thinking blocks to an account for six models: Claude Fable 5.2, Claude Mythos 5.2, Claude Opus 5.6, Claude Sonnet 5.6, Claude Sonnet 5.5 and Claude Haiku 5.5. Their blocks work only in the account that produced them or in a linked account. Sent from anywhere else, they are dropped by the API without being billed, and the drop doesn't cause the request to fail. The definition of your account varies by platform.